# Self-test: true or false on Compliance API sessions

These statements concern the session endpoints that Claude Enterprise organizations call. Local sessions run on users' machines; remote sessions include Cowork in the cloud, Claude Tag, and Claude Duet.

**1. Every session transcript is kept for 6 years.**
False. Six years is the default for local transcripts only. A finite custom conversation retention period replaces it, and organizations with HIPAA readiness enabled keep local transcripts for 30 days. Remote transcripts, including Claude Tag's, have no default retention period.

**2. A session endpoint can delete a session.**
False. Both families are read-only.

**3. No Compliance API call ever removes a remote session.**
False. Deleting a project in the new projects experience through the Compliance API takes its remote sessions with it.

**4. Removing the organization-wide installation from an Enterprise Grid deletes Claude Tag transcripts.**
False. The deleting events are removal of the channel from Claude Tag (apart from what a channel removal leaves), deletion of the channel in Slack, disconnection of the workspace or Enterprise Grid, and uninstalling the Slack app from a workspace.

**5. A captured Claude in Chrome local session outlives the user's deletion of the conversation.**
True. It also outlives deletion of the scheduled shortcut (a saved prompt run on a schedule) that started it. Remote sessions and chats from the same browser extension differ: once the user deletes one, the API stops returning its message content. Retention can also remove conversations before an export reaches them, so run exports regularly.

**6. An unchanged `updated_at` means a Claude Duet transcript is unchanged.**
False. Claude Duet sessions (beta, `product_surface` `claude_duet`, remote endpoints) can gain messages while `updated_at` stays the same. Refetch the transcript periodically.